**Budget is tight. Surely running code on an uploaded file costs more than just letting Claude read the table inline?**

Anthropic's test found the opposite. It put 25 aggregate questions to Claude Sonnet 5 about a 1,862-row public CSV and checked them against answers computed by pandas.

| Approach | Correct | Run cost |
| --- | --- | --- |
| Files API upload with code execution | 25 of 25 | $0.40 |
| Table pasted into the prompt | 7 of 25 | $5.01 |

Uploading cost about a twelfth as much and got every question right. The pasted table added about 91,000 input tokens to each request. Claude Opus 5 showed the same pattern. Note one condition of the comparison: neither approach used prompt caching.